**Q: Zoom Video SDK on Windows: what's the first object I create, and how do I hook up events?**

Call `CreateZoomVideoSDKObj()`. It returns an `IZoomVideoSDK*`, the singleton that serves as the entry point to the Zoom Video SDK for Windows. According to the Windows API reference in the Zoom plugin of Anthropic's knowledge-work-plugins repository, two methods on that object handle setup. `initialize(params)` initializes the SDK, is called once, and returns a `ZoomVideoSDKErrors` value. `addListener(delegate)` registers your event callbacks and returns `void`.

```cpp
IZoomVideoSDK* sdk = CreateZoomVideoSDKObj();
ZoomVideoSDKErrors err = sdk->initialize(params);  // call once
sdk->addListener(delegate);                        // returns void
```